A bowling-league platform pairs a TypeScript web backend with a C# scoring service, and both are about to get Claude-written match recaps by way of Google Cloud. The developer is filling in the build scripts and needs the right install command for each.

Both languages have a dedicated Vertex package for Claude Models on Google Cloud (Google managed), the offering that Google operates within Agent Platform. For the TypeScript backend, this command provides the `AnthropicVertex` client:

```bash
npm install @anthropic-ai/vertex-sdk
```

The C# scoring service installs its own package, and its client class is named `AnthropicVertexClient`:

```bash
dotnet add package Anthropic.Vertex
```

The class names differ slightly, which is easy to miss when copying notes between the two codebases. Either client authenticates with Application Default Credentials, puts the `model` value into the endpoint URL and sets `anthropic_version` itself.